Nobody deployed it and no Owner can place it: a certificate or token like that on a Claude Enterprise MCP tunnel sends you into the response to a compromised MCP tunnel every time. What can vary is the revocation. Usually the Owner revokes the item, but the exception for a certificate authority (CA) with no recorded fingerprint blocks revoking any certificate on the tunnel. The tunnel check calls an item unknown when no cluster or host uses it and no Owner recognizes it.